**Why the production report includes a map of the floor**

A supervisor picks up a point such as "the bottleneck is the second machine in Cell B" faster from a map than from a table. That is the stated reason the Claude for Manufacturing plugin (GitHub repository anthropics/claude-plugins-official) adds a schematic of the plant's own floor to its daily report, with figures placed where each machine is. The map presents results the report already holds, so each value matches a row in the report's figures block and none is a new calculation. This schematic is the floor view of the `daily-production-report` skill.